**Q: The tunnel already exists, so surely I can jump to the certificate part of setup for the second install? Claude Enterprise MCP tunnel, moving to a new certificate option.**

Don't jump ahead. The second install follows the Helm setup or the Docker Compose setup from start to end, as another install of an existing tunnel. Bring two choices into it: the new certificate option, and on Helm any `gateway.replicaCount` that you picked to keep all installs within three tunnel clients (pods and hosts), such as `1` beside one default install. Use the second install's own name in each step and command, and work in its new directory. The first install's ordinary removal waits until the second passes the setup page's tool call test.